**How do I control how long Claude Code hangs on to old transcripts? I use the Code tab in Claude Desktop too.**

Two settings keys deal with transcript age. `cleanupPeriodDays` chooses how many days Claude Code keeps transcripts before deleting them, and it can go in any settings file: user, project, local or managed.

Transcripts from Claude Desktop's Code tab have a separate key, `desktopSessionCleanupPeriodDays`, which sets an age limit in days for them. Its scope is narrower. It belongs only in user settings (`~/.claude/settings.json`) or in the managed settings that your organization deploys, so don't put it in a project's `.claude/settings.json` or `.claude/settings.local.json`.